# Research Only or Full Protocol: the two modes of the clinical-trial-protocol skill

The clinical-trial-protocol skill in the anthropics/healthcare GitHub repository generates clinical trial protocols for medical devices or drugs. When invoked, it tells Claude to display a welcome message with mode selection and to wait until the user picks 1 (Research Only), 2 (Full Protocol) or 3 (Exit). Both working modes store their data in waypoint files, which are JSON or markdown files in the `waypoints/` directory.

| | Research Only (option 1) | Full Protocol (option 2) |
|---|---|---|
| Steps run | Steps 0-1 only | Steps 0-5, in sequence until complete |
| Main product | A formatted markdown research summary | A complete protocol |
| Closing message | Location of the research summary and an offer to continue with the full protocol | Congratulations, the protocol location and next steps |

In Research Only Mode, Claude is told to read the waypoint files once Step 1 finishes and to write a comprehensive, well-formatted summary to `waypoints/research_summary.md`. A completion message presents the key findings, and the user may then go on to the full protocol or exit.

Full Protocol Mode begins with a check for existing waypoints. If there are any, the workflow resumes from the last completed step. If there are none, it starts at Step 0.

The skill's final output instructions also have Claude remind the user of the disclaimers, which describe the generated protocol as preliminary.